**How do I delete a Plugin's installation setting through the Claude API? I can't find the route.**

Use the Remove Plugin Installation Setting endpoint of the Plugins API:

```
DELETE /v1/organizations/plugins/{plugin_id}/installation_settings/{target}
```

It takes away an installation setting that an organization-owned Plugin holds on its own, and it does so for one target per call. That target is either the whole organization or a single RBAC Group. The `{plugin_id}` segment identifies the Plugin, and `{target}` says whose setting goes away. Member-owned Plugins are outside its reach and get a 404. The Plugins API is open to Claude Enterprise organizations only, not to Claude Platform (Claude Console) organizations or those with HIPAA readiness enabled, and the call needs an Admin API key with the `write:plugins` scope.